On Claude Platform on AWS, Claude Code runs no advisor until someone chooses one, using `advisorModel`, the `--advisor` flag or the slash command. Anyone who wants the feature off can set this variable:

```bash
CLAUDE_CODE_DISABLE_ADVISOR_TOOL=1
```

These rules came with version 2.1.300, the release that added the `/advisor` command to Claude Platform on AWS.